**Where should credentials and MCP servers go on a thread: in each call or on the thread itself?**

Put them on the thread if you use `thread.toolRunner()` or might resume by hand. This applies to message threads (beta) in the Anthropic TypeScript SDK, which keep the conversation on the server. The reason is that a tool runner that resumes a call sends the tool results without that call's values, so credentials or MCP servers supplied only per call would be missing from that request.

If you do rely on per-call values, pass them again in these situations: after any failed call, after a broken stream, when you pass a resumption token, and when you disable resumption.